# Worked Example: From a Folder of Files to a Budget Workbook in Claude Cowork

Priya has a Pro plan and the Claude Desktop app open on her Mac. A folder on her computer holds a quarter's expense files, and she needs a spreadsheet, a short slide deck and a written summary.

**Starting the task.** Chat and Claude Cowork, Claude's mode for multi-step agentic work, share one home on desktop, web and mobile. Priya goes to the usual message box, selects "Cowork", and writes: "Total the expenses in my Q3 folder by category, then build a workbook, a short deck and a Markdown summary."

**Reaching the files.** She uploads nothing. On desktop, Cowork reads from and writes to local files directly, so there are no manual uploads or downloads. This access depends on the Claude Desktop app for macOS or Windows being open and connected.

**Receiving the deliverables.** Cowork produces an Excel spreadsheet with working formulas and a PowerPoint presentation, two of its output types alongside formatted documents. If the workbook or slides need more work later, Priya can continue editing them with Claude for Excel and PowerPoint.

**Fixing one paragraph.** The second paragraph of the summary runs too long. Since the draft is a Markdown document, she highlights that text, clicks "Edit with Claude", and types "Cut this to two sentences." Claude makes the change at the marked spot, and she never has to explain in the task thread which part she meant.

**Switching back.** For a quick, unrelated question afterward, she selects "Chat" in the same message box and is back in a regular conversation.